Job postings often omit a salary, which tempts a schema author to make that field optional. In Claude structured outputs, the better habit on every model is to keep all properties required and permit `null` where the input may have no value, because this avoids losing values. One cost applies to Claude 5.5 and earlier models, where nullable properties are counted against the limit on union types. The pattern is a required property with a nullable type:

```json
{
  "type": "object",
  "properties": {
    "title": { "type": "string" },
    "salary": { "type": ["number", "null"] }
  },
  "required": ["title", "salary"],
  "additionalProperties": false
}
```